A well-chosen name and an intuitive parameter did not make up for undocumented syntax in the Claude Cookbook's "Tool evaluation" sample report (September 2025). The recipe's evaluation prompt asks each agent (model configured as `claude-sonnet-4-6`) to comment on whether tool names are clear and parameters well documented. Agents approved of the name and found the single input easy to understand, yet noted that nothing described its syntax requirements or limits. The items under review were the example tool "calculator" and its `expression` parameter.